A Claude Code champion's posts are most useful when they describe a technique colleagues can reuse tomorrow. The champion is the engineer helping a team adopt Claude Code, and a good post might explain that running `/init` generates a `CLAUDE.md` from the repository. Status updates about finished outcomes, such as "I migrated the payments service with Claude" or "Claude saved me a lot of time this sprint", are less useful. Techniques compound as they spread through a team, and status updates do not.